**Q: Can I start the ip-legal trademark clearance skill without typing any details?**

Yes. The trademark clearance skill in the IP Counsel plugin (`ip-legal`, from Anthropic's repository anthropics/claude-for-legal) is invoked as `/ip-legal:clearance`, and the argument is optional. Run it bare and the skill asks you for the mark, the goods, the classes and the jurisdictions:

```
/ip-legal:clearance
```

If you already have the details, put a description of the proposed mark, the goods or services and the jurisdictions in quotes after the command:

```
/ip-legal:clearance "APEXLEAF for an outdoor apparel line, planned launch US + EU"
```

Either form produces a first-pass triage of the mark, which is not a clearance opinion.